Every time someone new joins a car-sharing startup, they paste a secret string into a constants file so the trip-summary prototype can reach Claude, then try to remember to remove it before committing.

The Anthropic SDKs make that step unnecessary, because the Claude API client can be created with no key in the code:

- Java: `AnthropicOkHttpClient.fromEnv()`
- PHP: `new Client()`
- Ruby: `Anthropic::Client.new`
- Rust: `Client::from_env()?`

The SDK finds credentials itself. It reads the `ANTHROPIC_API_KEY` environment variable automatically:

```bash
export ANTHROPIC_API_KEY="sk-ant-..."
```

Alternatively, a developer signs in through the browser with the `ant` CLI, the recommended option for local development:

```bash
ant auth login
```

Those sign-in credentials are used only when `ANTHROPIC_API_KEY` isn't set. For code running in CI or on a server with an identity provider, Workload Identity Federation is the option to set up instead.